# Settings Reference for the Zoom Video SDK for Windows

The video-sdk/windows skill in the partner-built Zoom plugin for Claude (anthropics/knowledge-work-plugins) gives guidance on values set at initialization, at join and when subscribing to video.

**Memory mode, set at initialization.** Three fields of `init_params`, namely `videoRawDataMemoryMode`, `shareRawDataMemoryMode` and `audioRawDataMemoryMode`, should always be `ZoomVideoSDKRawDataMemoryModeHeap`. Large video frames can cause issues in stack mode.

**Audio options, set at join.** The best practice is `session_context.audioOption.connect = false` with `session_context.audioOption.mute = true`. Audio is connected later, inside the `onSessionJoin()` callback, by getting an `IZoomVideoSDKAudioHelper` from `video_sdk_obj->getAudioHelper()` and calling `startAudio()`. The skill reports that every official Zoom sample follows this pattern, which keeps joining apart from audio initialization for better reliability and error handling.

**Aspect and resolution, set at subscription.** The Canvas API, in which the SDK renders directly to a window handle, takes both values in `canvas->subscribeWithView(hwnd, aspect, resolution)`.

| Aspect value | Effect |
|---|---|
| `ZoomVideoSDKVideoAspect_Original` | Letterbox/pillarbox, no cropping |
| `ZoomVideoSDKVideoAspect_FullFilled` | Fills the window, may crop edges |
| `ZoomVideoSDKVideoAspect_PanAndScan` | Smart crop to fill the window |
| `ZoomVideoSDKVideoAspect_LetterBox` | Full video with black bars |

| Resolution value | Note |
|---|---|
| `ZoomVideoSDKResolution_90P` | |
| `ZoomVideoSDKResolution_180P` | |
| `ZoomVideoSDKResolution_360P` | Good balance |
| `ZoomVideoSDKResolution_720P` | HD quality |
| `ZoomVideoSDKResolution_1080P` | |
| `ZoomVideoSDKResolution_Auto` | The SDK decides; recommended by the skill |